**"Switch models when a message is flagged" and subagents (Claude Code 2.1.318)**

"Switch models when a message is flagged" is a Claude Code setting, and one of its values is "Ask each time". Version 2.1.318 changed how subagents respond to that value. With "Ask each time" chosen, a subagent stops instead of switching to another model. The changelog entry describes only subagents under this particular value.